**Q: Can somebody give me the short checklist for getting Claude API user profiles running, and tell me what can happen in parallel?**

There are three steps:

1. Create a user profile for each end customer (a customer who uses Claude through your product or platform), and send the profile's ID on every request you make for them.
2. Check that your end customers' requests carry a user profile ID.
3. If you offer end customers zero data retention (ZDR) in promptable offerings on certain models, accept terms that cover their traffic, then check which end customers are eligible and split your traffic into workspaces.

The third step is conditional, and you can start it before you finish the other two.